**`retryWithBackoff`**

`retryWithBackoff(fn, maxRetries = 3)` is the exponential backoff helper that the Team Chat troubleshooting guide in the partner-built Zoom plugin (anthropics/knowledge-work-plugins) recommends for Zoom rate limiting. On `error.status === 429` it waits `Math.pow(2, i) * 1000` milliseconds and tries again. Any other error is rethrown immediately, and exhausting the retries throws 'Max retries exceeded'.

```javascript
async function retryWithBackoff(fn, maxRetries = 3) {
  for (let i = 0; i < maxRetries; i++) {
    try {
      return await fn();
    } catch (error) {
      if (error.status === 429) {
        const delay = Math.pow(2, i) * 1000;
        await new Promise(resolve => setTimeout(resolve, delay));
      } else {
        throw error;
      }
    }
  }
  throw new Error('Max retries exceeded');
}
```